A consultant preparing findings, recommendations, client presentations or charts for a technical report is one user that a Claude marketplace listing has in mind. A founder producing communications, offering documents or marketing materials is another, as is a salesperson or sales engineer working on technical presentations, request for proposal (RFP) responses, product documentation or price quotes. The listing describes these as uses of Send, a plugin for sharing HTML made in Claude as a link.